**Q: After a tool runs, we inject a system message saying "approved, go ahead with the deploy." Claude Opus 5.6 sometimes acts as if it never saw it. Bug on our end?**

Probably not a bug in your code: the position of the message matters. In a system message that comes right after tool results, Claude Opus 5.6 might ignore text such as a decision or a handoff note, and your approval is exactly that kind of decision.

Change how the message begins. Open it with a line that introduces the text, then give the decision. For example, start with "The reviewer's decision on the deploy follows." and put "Approved, go ahead with the deploy" beneath it. Make the same change to any handoff notes that your Messages API code places after tool results.